**Large displays need scaling in your own code**

A desktop with a very large display can produce captures beyond what the model accepts, and the Claude API answers an image over the model's limits with a rejection. Nothing in the SDK shrinks the capture first. Scale it down in your driver, the code that operates the desktop, because the computer toolset in the Python and TypeScript SDKs (beta) leaves image sizes as they are.